# Design note: the limits of Claude Duet's access to Link

Link, Stripe's digital wallet, can be connected to Claude Duet so that it pays for approved purchases. Claude Duet is a research preview for Pro and Max plans in the US, and a US payment method is required. This note describes what the connection exposes, what it can't do, and how a user ends it.

**Visible information.** For each saved payment method, Claude Duet sees four things: its nickname, its expiration date, the card type, and the last four digits of the card or bank account. Shipping addresses are visible too.

**Withheld information.** The full credit card number, known as the PAN, isn't given to Claude. The same holds for the full bank account number.

**Unsupported payments.** Recurring payments are outside what Claude Duet can do with Link.

**Ending the connection.** Disconnection happens inside Claude Duet. The user selects their Claude Duet avatar, selects payments, chooses Link, and selects "Disconnect."

**Responding to an unfamiliar purchase.** Disconnecting is one part of the response when a user finds a purchase that they don't recognize. The full response is:

1. Deny any pending approval requests.
2. Disconnect Link from Claude Duet with the steps above.
3. Contact Link Support promptly at https://support.link.com/topics/link-agent-wallet.